According to the variance-analysis skill in Anthropic's finance plugin (knowledge-work-plugins repository), three comparisons answer distinct questions. Forecast vs Budget shows how expectations have changed since planning and helps identify planning accuracy issues. Actual vs Prior Period serves trend analysis and sequential performance, and it is useful when the budget is not meaningful, as with new business lines or after an acquisition. Actual vs Prior Year serves year-over-year growth analysis and gives a seasonality-adjusted comparison.